**How subagents reduce latency on the Claude API**

Subagents, which on the Messages API are separate requests that each handle one piece of a task for a main agent, cut latency through parallelism. The condition is that the task splits into independent pieces. Those pieces are sent together and run at the same time, so the wait equals the time of the slowest one. Three fact lookups in a claim record are a typical case.